A designer working on a fitness-logging site is sketching the screens that a member sees when logging in with a Claude account. He needs to know what happens after the member leaves the site and what comes back.

With Sign in with Claude, in beta on Claude Platform, the sequence has four steps:

1. The member chooses Claude, from the login page or from the site's connector, and signs in to Claude.
2. Claude shows an approval page with the app's name and its request: an identifier for the member's account, plus email address and name if the app requests them.
3. The member approves, and the browser returns to the site's server.
4. The app receives a signed ID token that carries those details.

The approval page is Claude's, so the designer doesn't draw it.